**What to check when opening an SSH link**

An SSH link, a `claude://code/new` link with `ssh_host` set, opens Claude Desktop's page for a new Claude Code session on a remote host (Desktop v2.110.0 or later). Since anyone can write one, users should review it at two points:

- Before confirming the connection, check the host and the folder.
- Before sending, check the prompt and the selected environment.

If you share such links, tell the people who open them to make these checks.